Checking whether farm plots lost forest after the EU Deforestation Regulation cut-off, spotting which Article 9 information is still missing per supplier, and preparing a signed Annex II Due Diligence Statement are tasks that one Claude marketplace plugin says it handles. That plugin is named EUDR compliance, after the regulation's abbreviation, and its listing is found at claude.com/marketplace/plugins/eudr-compliance.